**I tagged Claude at the bottom of a very long Slack thread and it missed a decision from near the top. Doesn't it read the whole thing?**

Not when you bring it in midway. A Claude Tag session reads its own thread and its channel, but mentioning `@Claude` partway into an existing thread gives it a window of that thread's messages, not every message. Replies from other bots are filtered out as well.

In a long thread, restate anything critical in the message where you tag Claude. If the team settled on a deadline early on, or a bot posted a detail that the task depends on, repeat it in your own request.